Go developers who have used `anthropic.ThinkingConfigParamOfEnabled(N)` on older Claude models may look for a matching one-call constructor for adaptive thinking, the Claude API mode in which Claude picks its own amount of reasoning. The Anthropic Go SDK has none, and a `ThinkingConfigParamOfAdaptive` function is not part of it. Two steps do the job: store the adaptive config in a variable, then put a pointer to it in the union.

```go
adaptive := anthropic.ThinkingConfigAdaptiveParam{Display: anthropic.ThinkingConfigAdaptiveDisplaySummarized}

// field of anthropic.MessageNewParams:
Thinking: anthropic.ThinkingConfigParamUnion{OfAdaptive: &adaptive},
```

The `&` takes the address of the `anthropic.ThinkingConfigAdaptiveParam` value for `OfAdaptive`.